If verification fails, the deployment of a Helm-installed MCP tunnel in Claude Enterprise is not restarted. That protection matters when moving to a certificate authority (CA) that setup added. With the stored CA already exported from the `mcp-tunnel` Secret to `ca.crt`, and OpenSSL 3 available, run:

```bash
kubectl -n mcp-tunnel get secret mcp-tunnel -o jsonpath='{.data.tls\.crt}' | base64 -d |
  openssl verify -no-CApath -no-CAstore -CAfile ca.crt &&
  kubectl -n mcp-tunnel rollout restart deployment/mcp-tunnel &&
  kubectl -n mcp-tunnel rollout status deployment/mcp-tunnel
```

A passing check prints `OK`; otherwise revoke nothing. The part that puts the new certificate into service is `rollout restart`. Replace `mcp-tunnel` if your install name differs.